**The MCP Inspector `--dev` flag**

`--dev` is a web-only flag of the MCP Inspector. It runs the Vite dev server in place of the pre-built bundle, which matters to people working on the Inspector itself.

```bash
mcp-inspector --web --dev
```

Production `--web` serves a built bundle. The published package always ships that bundle. A fresh source checkout does not have it, so the runner builds it on demand at the first launch.